An event-ticketing company keeps an internal wiki page titled "How to retry a declined Claude request with another model." It shows one snippet from one team's codebase. A second team, whose seating assistant is written in a different programming language, pastes the option names from that snippet and expects them to be valid.

The snippet configures client-side fallback, in which middleware in the Claude SDKs hands a refused request to another model. That middleware differs by language. Its names and options are given separately for each SDK, along with its retry rules.

The second team should look up the middleware's name and options for its own SDK and read the retry rules before relying on any behavior seen in the first team's service. The wiki page is better split by language, so that each entry records the names and options of one SDK and notes where that language differs from the others.